Claude Approvals can react in several ways when a condition in its policy uses Code Review's result and Code Review skips a push from Claude Code's PR Steward. It can, for example, count an earlier review's result, such as one that the policy's `reuse` key keeps, and the **Claude Approvals** check can then pass on commits that Code Review skipped. It can also start a billed review itself, or fail the check. Commenting `@claude review` gives the policy a new result.